**Am I right that the setup interview in the ai-governance-legal plugin exists so that the plugin's other skills all work from one picture of our company?**

Yes. In Anthropic's claude-for-legal repository, the cold-start-interview skill of that plugin writes what it learns into the plugin config so that every other skill in the plugin reads from the same understanding. It sets out to learn four things about your team: what role the company plays in the AI supply chain, which regulations actually apply to it, where its red lines for AI use cases lie, and what a good impact assessment looks like at that company.